What comes back once a pharmacy-shelf stocking assistant has answered Claude's inventory query, while a supplier page fetch from the same reply is still outstanding? The developer's parser assumes that every response begins with text.

On the Claude API, the incoming `tool_result` blocks are attached to the assistant turn that remains open. The API then runs the deferred server tool, meaning the Anthropic-run call it held back, and lets Claude continue. If Claude called that server tool directly, the next response starts with the result block answering the earlier `server_tool_use` `id`. Newly generated content and a fresh `stop_reason` follow.

For `web_fetch`, that first block has type `web_fetch_tool_result`, and its `tool_use_id` equals the `srvtoolu_` id from the previous response. The `server_tool_use` block is not repeated, so the parser has to pair the two by id across responses.